To have a Claude conversation summarized on Amazon Bedrock's `bedrock-runtime` endpoint, send its messages with the `compaction` parameter set to `{"type": "summarize"}`. The feature is called compaction on demand. It is a beta, so in the Anthropic Python SDK (`pip install -U "anthropic[bedrock]<2"`) the call goes through `beta.messages.create` and names `compact-2026-09-04`.

```python
from anthropic import AnthropicBedrock

conversation = [
    {"role": "user", "content": "Name the main entities for a recipe app."},
    {"role": "assistant", "content": "Recipe, Ingredient, and Step."},
    {"role": "user", "content": "Now suggest field names for Recipe."},
]

response = AnthropicBedrock(aws_region="us-west-2").beta.messages.create(
    model="global.anthropic.claude-opus-4-6-v1",
    max_tokens=16000,
    betas=["compact-2026-09-04"],
    messages=conversation,
    compaction={"type": "summarize"},
)
```

The model ID shown is Claude Opus 4.6 on Bedrock.